Children using a bedtime-story app stare at a blank screen while the agent writes, and then the whole tale appears at once. The app runs on Claude Managed Agents, where this is the default: reply text reaches the session event stream as a buffered `agent.message`, emitted only after the model request that produced it completes.

Event deltas, a beta feature (header `managed-agents-2026-04-01`), let the story appear as it is written. After the client opts in on its stream connection, two preview event types arrive. `event_start` announces the type and `id` of the upcoming event, and `event_delta` events carry pieces of text to append. In the Python SDK the opt-in looks like this:

```python
with client.beta.sessions.events.stream(
    session.id, event_deltas=["agent.message"]
) as stream:
    for event in stream:
        print(event.type)
```

Previews are best-effort, so the buffered `agent.message` remains the authoritative text of the story.